"Hole too big" and "Hole diameter 0.512 in" could describe the same part, but only the second gives a measured value. A nonconformance report should use the measured form whenever a measurement can be had. That pair of phrases is the illustration offered by `ncr-writeup`, the skill that writes nonconformance reports in the Claude for Manufacturing plugin from Anthropic, for how to record what was found.